The team behind a warehouse-scheduling assistant plans to put its Claude safety-data bucket in the company's general AWS account, where several other teams have broad permissions. The developer asks what those colleagues could do to it.

For customer-owned storage in Enterprise Frontier Safeguards (EFS), a beta on Claude Platform, two groups of people in the AWS account matter: anyone able to create IAM roles, and anyone with wide Amazon S3 and AWS KMS permissions. Either can read your Transcripts and Safety Case files, delete files, and cut off Anthropic's access to the bucket.

The developer should check who holds those permissions before choosing the shared account. Anthropic recommends a dedicated account that holds only this bucket and that no other Anthropic organization has used for customer-owned storage.